A company that hands Claude API access on to small web agencies wants to give newcomers a free first day by absorbing the cost. Each of those unmarked model requests comes back with `linked_billing_required`.

The error shows that Anthropic has made the organization *limited to billing customers*, a limit it sets on some organizations that pass Claude API access on to their customers. Such an organization must use Linked billing, a beta feature of Claude Platform OAuth, to bill every model request to a linked user profile (the record that stands for a customer). It can't pay for requests itself, so advice to use `bill_to: self` doesn't apply.

Each request names the profile in the `anthropic-user-profile-id` header, sends the `user-profiles-billing-2026-10-01` beta header, and includes:

```json
{
  "billing_policy": { "bill_to": "user_profile" }
}
```

Questions about the limit go to Anthropic support or your Anthropic account team.